Root and the SSH user on a remote host can obtain any token that Claude Desktop passes there for Claude Models on Google Cloud (Anthropic managed). In SSH Code sessions that no launcher starts, that is the helper script's token or the default-scope token from in-app Google sign-in. A credentials file on the host is exposed as well, possibly to commands, hooks and local MCP servers. Because a service account key stays secret material for a long time, restrict read access to the SSH user and keep the key off untrusted machines. Apply the same standard of trust to the entries in `sshHostAllowlist`.